An operations director is comparing how large software vendors introduced AI, and she wants to know whether any of them covered customers, developers and general staff in one effort. Smartsheet is an example of that approach. It is a work management platform used by more than 120,000 organizations, including over 85% of the Fortune 500. In early 2026 the company deployed Claude across three surfaces, each for a different audience. Customers got a conversational AI layer. The engineering team got Claude Code. Every employee got Claude Enterprise. For her comparison, the director can therefore list Smartsheet under all three audiences, with early 2026 as the date of the deployment and a different Claude offering recorded against each group.